# Worked example: four developers, four default renderers

Fullscreen rendering is a research-preview drawing mode for the Claude Code CLI that ends flicker, supports the mouse, and keeps memory flat in long conversations; its behavior may change. In these cases nobody has a renderer environment variable, a saved `tui` setting, a failed fullscreen start, screen reader mode, iTerm2 `tmux -CC`, or an SSH connection to Windows. The default therefore depends on whether the session fetches feature flags from Anthropic.

**Amara** has a session that fetches feature flags, and she first used Claude Code on June 1, 2026. That is on or after May 6, 2026, so she starts in fullscreen.

**Ben** also fetches feature flags but began in April 2026. He starts in classic. Claude Code may show him a startup dialog offering the switch. If he accepts, it relaunches as `/tui fullscreen` would and saves the setting once the relaunched session has started successfully.

**Chen** works through Amazon Bedrock, so his session doesn't fetch feature flags. The same is true of Google Cloud's Agent Platform, Microsoft Foundry, and sessions with telemetry turned off. His machine's first launch ran v2.1.239, which meets the "v2.1.239 or later" condition, so he starts in fullscreen.

**Dana** uses Microsoft Foundry, and she chose **Not now** when the dialog appeared. Claude Code no longer offers on her machine. For sessions without feature flags, that condition is checked before the version rule, so she starts in classic. Three launches that showed the dialog, answered or not, would have ended the offer as well.